**Worked example: reading one outcome run event by event**

A client in Claude Managed Agents (beta) sends a `user.define_outcome` asking for a spreadsheet, with a rubric that a separate grader applies to each iteration. The client follows progress on the session event stream. Polling the session's `outcome_evaluations` list is the alternative source of status.

1. A `span.outcome_evaluation_end` arrives for iteration 0 with `result: "needs_revision"`. The grader has finished a pass, but the session keeps running and the agent starts revising. A loop that stopped on this event type alone would quit here, with the spreadsheet unfinished.
2. A second `span.outcome_evaluation_end` arrives for iteration 1 with `result: "satisfied"`. This result is terminal for the outcome.
3. A `session.status_idle` event follows. The client's drain loop, which reads events until the session has stopped, tests it with the usual gate:

```
event.type === 'session.status_idle' && event.stop_reason?.type !== 'requires_action'
```

The stop reason is not `requires_action`, so the session is not waiting on the client, and the loop ends.

4. With the session idle, the client lists files through the Files API using `scope_id=session.id`, as it would for any session output. The `files.list` request includes the `managed-agents-2026-04-01` header, which `scope_id` requires. The spreadsheet is available because the agent wrote it to `/mnt/session/outputs/`; a self-hosted sandbox has no such directory.

Had the client sent `user.interrupt` during the revision after step 1, and the session was not paused at its budget, the outcome would have been paused with `result: "interrupted"`. The session would then sit `idle`, open to a new outcome or a conversational turn.